**Comparison: two pitfalls in job-post-builder**

The `gotchas.md` reference file of the job-post-builder skill lists five pitfalls. The skill ships in Anthropic's small-business plugin, in the anthropics/knowledge-work-plugins repository on GitHub. Three of the pitfalls are missing candidate details before entering the browser, re-asking for context already provided, and silently expanding the user's existing format. The other two, DocuSign login state and inventing compensation figures, are compared here.

| | DocuSign login state | Inventing compensation figures |
|---|---|---|
| Situation | Claude has just navigated to `https://app.docusign.com`. | The user has provided no compensation. |
| Mistake | Claude tries to upload the offer letter at once. | Claude writes a salary range of its own. |
| Instruction | Claude checks for a login screen immediately. | Claude leaves the range out of the job post entirely. |
| Next step | If a login prompt shows, Claude pauses, asks the user to log in and waits for confirmation. | Claude puts `[ANNUAL SALARY — confirm with HR]` in the offer letter. |

The harms differ in kind. For the login case, the file describes a technical failure: DocuSign redirects unauthenticated sessions silently, so browser automation without a login check attempts clicks on UI elements that don't exist, then fails partway through and gives no clear error. For compensation, the file points to consequences for the business, saying that invented figures create legal and HR liability. It quotes the skill's own instruction on the point: "Don't invent a range."

The remedies differ as well. A login prompt halts the work until the user confirms having logged in. A missing salary is handled inside the documents themselves, by omission in the job post and by the bracketed placeholder in the offer letter.